**What happens if I namespace `traceparent` in MCP's `_meta`?**

*To keep things tidy I was going to send the trace ID as `io.modelcontextprotocol.traceparent`. Seems harmless, and more consistent with other metadata keys. Any downside?*

Yes: it will break traces and log correlation. SEP-414, the Model Context Protocol (MCP) proposal on OpenTelemetry trace context propagation (created 2025-04-25, Final), gives `io.modelcontextprotocol.traceparent` as its example of a differing interpretation that causes this damage. Send the plain key `traceparent` in `_meta` instead. The trace context keys `traceparent`, `tracestate` and `baggage` are a documented exception to the DNS prefixing convention for `_meta` keys, so leaving the prefix off is the correct form and keeps you compatible with existing implementations and the OpenTelemetry semantic conventions.